The Single sign-on step of the Claude for Government setup wizard connects a tenant to the agency's identity provider using either OIDC or SAML. It displays values meant for the provider: the administrator creates an application in the identity provider and pastes in whichever of those values apply. When the provider uses SAML, the administrator pastes the provider's metadata XML on the SAML tab.